**Q: First message of a brand-new Claude Code session and I get "Prompt is too long". How do I tell if it's my paste or my setup?**

A single-exchange conversation can't be compacted, so Claude Code's message points at the cause. When the API reports token counts, you see the request size and the limit, then one of two explanations. "This conversation's own content is most of it" means start with smaller files or less pasted text. "This conversation is only ~N tokens" means the rest is system prompt, tool definitions and attachment content, so reduce attached files or tools, or start with less context.

Without token counts from the API, the message either quotes the provider's error after `the provider said:` or says the size comes mostly from system prompt, tool definitions, or attachments.